**Where memory extraction happens in the commerce agents**

Extracting memory from a conversation is possible on just one of the three ways to run Anthropic's Claude Commerce Agents: the Messages API path. It takes place once a turn has finished streaming:

```python
await agent.update_memory(messages, session)
```

Before that call, the host has consumed five kinds of event: `text_delta`, `tool_call`, `ui`, `cart_update` (replaced by `change_update` for the merchant agent) and `turn_complete`. All of them come from iterating `agent.stream_turn(messages, session, state)` with `async for`.